An `env_...` ID identifies an existing Claude Managed Agents environment, the sandbox configuration that can be reused across agents. To reuse one with the `ant` CLI, write no `environments/<name>.yaml` file, since `ant apply` would create a second environment from it. Leave the environment out of the command:

```sh
ant apply agents/<name>.md
```

Then supply the existing `env_...` ID wherever an environment is named, including the runtime code that creates sessions and the `environment_id` of a deployment file.